Non-PDF files in a Claude `document` block fall into two groups. Plain text files such as .txt, .csv, and .md are usable as they are: upload them to the Files API with MIME type `text/plain`, then reference them by `file_id`. Binary formats such as .docx and .xlsx are unsupported in these blocks. Those files need conversion to text or PDF before Claude can receive them through a `document` block.